Uploading an image from a URL, getting catalog items and getting account details are three tasks named by tools in one Claude marketplace listing. The exact identifiers are `upload_image_from_url`, `get_catalog_items` and `get_account_details`. They are three of the 24 tools shown for the Klaviyo plugin, and `upload_image_from_url` is the only one of the 24 with images in its name.